**The macOS and Linux sample budget status line for Claude Desktop on 3P**

The sample status line program for Claude Desktop on third-party (3P) on macOS and Linux is a shell script that prints a line like `■■■■■■■■□□ 82% of $500 used this month`. It reads `/opt/example/budget.txt`, which your own scheduled job keeps up to date with dollars used and the limit as two whole numbers, for example `410 500`. Unless the file holds two whole numbers, it prints nothing. The percentage used picks the ANSI color:

```sh
percent=$((used * 100 / limit))
if [ "$percent" -ge 90 ]; then color=31      # red
elif [ "$percent" -ge 70 ]; then color=33    # yellow
else color=32                                # green
fi
```